**When methodology drives the result, ask for the plan**

In valuations, financial modeling and comparisons across several companies, the chosen methodology has a significant effect on the outcome. A user working with Claude on these tasks benefits from spotting problems before any calculation time is spent, and from confirming that Claude's intended approach matches what the user expects. The way to get both is to request an analysis plan first, having Claude describe its approach ahead of execution.